A schema that fixes the format of Claude's responses (structured outputs) in a Message Batch request belongs in `output_config.format`, within that request's `params`. Code for the Claude API's beta Message Batches endpoint may still set the schema through an older parameter, which is marked deprecated and is due for removal in a future release. That older parameter is `output_format`, and requests that use it should move the schema to its replacement.